**Q: Scheduled Claude workflow started failing after our bot account edited the cron line. Scheduled runs have no actor, so why would that matter?**

They do have one. GitHub attributes a scheduled run to a repository user, usually whoever most recently changed the workflow's `cron` schedule. In your case, that is probably now the bot.

The Claude Code GitHub Action applies a human actor check on every event, scheduled runs included. It rejects any bot actor that isn't named in the `allowed_bots` input, and the run fails. The purpose is to stop bots from triggering Claude in a loop.

To fix it, list that bot in `allowed_bots`. You may be thinking of the write access check, which `schedule` triggers do skip; the bot check has no such exemption.